**Which token a sandboxed agent should hold**

An agent that calls Claude for a single customer from inside a sandbox needs a credential that bills only that customer. Under Linked billing (Claude Platform OAuth, in beta), that credential is the customer's OAuth access token, which lasts at most 1 hour. Because it expires, something has to renew it, and the renewal happens outside the sandbox: your back end performs each refresh and passes in the result. The token that makes renewal possible, the refresh token, is withheld from the sandbox entirely.